**"Billing issue" in Cowork**

"Billing issue" is the message that Cowork shows in third-party (3P) deployments of Claude Desktop when the inference provider or gateway refuses a request with HTTP 402. It was introduced in v4.4212.0 (2026-10-29), replacing "Something went wrong" for that case. The message comes without a Try again button.